**`autoInstallIdeExtension` in `~/.claude.json`**

`autoInstallIdeExtension` is a key in `~/.claude.json` that stops the Claude Code CLI from reinstalling the VS Code extension when it is set to `false`:

```json
{
  "autoInstallIdeExtension": false
}
```

After setting it, uninstall the extension again. Without this setting, the CLI reinstalls the extension when you run `/ide` from an external terminal while VS Code is running. Before v2.1.318, starting `claude` in the integrated terminal of VS Code reinstalled it too.